**`source` on a `BetaSkill` object**

The `source` field of the Claude API's `BetaSkill` object, returned by the beta Create Skill endpoint (`POST /v1/skills`), states where a Skill comes from. It appears as an object, and four values are possible:

- `"custom"`: authored by the platform user and private to their workspace
- `"anthropic"`: published by Anthropic, shared and read-only
- `"anthropic_example"`: a sample Skill published by Anthropic
- `"plugin"`: resolved from an installed plugin

```json
"source": {
  "type": "custom"
}
```